# Pull request: remove the prefill from the quiz grader

**Why.** The grader calls Claude Opus 4.5 through the Messages API and ends `messages` with a prefill, an `assistant` message (`The answer is (`) that Claude continues. Claude Opus 4.5 is deprecated on Anthropic-operated platforms, and a model's requests all fail once it is retired on a platform. Claude Sonnet 4.5 is no fallback, being retired there already. Partner-operated platforms keep separate schedules. The recommended replacements for both models reject prefills, and so does `claude-opus-5-6`, which this change adopts.

**New code (Python SDK).**

```python
import anthropic

message = anthropic.Anthropic().messages.create(
    model="claude-opus-5-6",
    max_tokens=1024,
    system="Answer with only the letter of the correct option. Work it out in your thinking first. The reply is plain text with no Markdown and holds nothing but the answer.",
    messages=[{"role": "user", "content": question}],
)
answer = next(
    (block.text.strip() for block in message.content if block.type == "text"), None
)
if answer not in ("A", "B", "C"):
    raise ValueError(f"Unexpected answer: {answer}")
```

**What changed.**

- `messages` now ends with the `user` question. The replacement technique depends on the output wanted, and a bare letter is a plain format, so the system prompt describes it.
- The prompt directs the reasoning into thinking so that the reply has no explanation attached.
- `max_tokens` rises from `1` to `1024`, since thinking tokens use up that limit. Teams porting this will find the name `maxTokens` in Java and PHP, and `MaxTokens` in C# and Go.
- The text block is picked by `type`, trimmed, and compared with the three valid letters.

**Reviewer note.** A `ValueError` on a response whose `stop_reason` is `max_tokens` can mean that no `text` block was produced. Increase the limit and send the request again.